**Message threads: HIPAA readiness, Inference hooks, and async tools**

Message threads, a beta feature of the Claude Messages API set with the `thread` parameter, aren't supported for organizations that have HIPAA readiness enabled or Inference hooks turned on. Async tools are unsupported in some cases only. A continue request, which sends just the messages since the previous response, can return a 404 error if it sends a `tool_result` block with `status: "running"` or a later block for such a call.